By Wednesday, a grant writer has used up her whole week's allowance in Claude, and the application is due Friday. Taking a break for a few hours won't help her, because it is the weekly cap that she has reached.

The fitting offer is a weekly reset, provided that her account has one. Limit resets are given occasionally to eligible Claude plans, and the weekly type returns the weekly usage limit to full right away. To use it, she opens Settings > Usage on the web, in Claude Desktop or in Claude Mobile, clicks "Reset for free" in the Limit resets section, and confirms. She can't undo it afterward. On some Team plans, there are also shared daily and weekly limits on the whole team's total usage, and her reset would not clear those.